Readers who reach the end of an earnings preview built with the earnings-preview-beta skill, part of the S&P Global plugin in the anthropics/financial-services repository, are warned that the content needs checking: "Analysis is AI-generated — please confirm all outputs". Directly below the warning comes the data credit and date, written as "Data: S&P Capital IQ, Kensho | [Month Day, Year]". In the HTML report template these are the `footer-disclaimer` and `footer-meta` elements, both inside the `page-footer` block.